**Q: Could a key that belongs to a sister organization under our parent read messages flagged in ours? I thought everything stopped at the org boundary.**

It's possible, because that boundary doesn't hold for every key. On Claude Platform, in some organizations, keys with `read:org_audit` can read flagged messages, and so can keys with `read:compliance_user_data`. Some of these keys reach the flagged messages of every organization under their parent organization.

The boundary you're thinking of applies to the cases. With the beta Safety Cases API, a Console Admin API key reaches only its own organization's Safety Cases, and those never hold a prompt or response. To work out who can read the flagged messages, look at keys with those two scopes across the organizations under your parent, not only at your own.